**My EKS pod's exchange with Anthropic returned an `expires_in` number. Milliseconds, I assume? And how do I know the token is the right kind?**

The unit is seconds, so don't divide by a thousand. When a Workload Identity Federation (WIF) exchange works, meaning that the pod's projected Kubernetes service-account token was posted to `https://api.anthropic.com/v1/oauth/token` and accepted, the response holds two things to check. The `access_token` starts with the prefix `sk-ant-oat01-`, and `expires_in` is a value in seconds. Seeing both confirms that your Claude API federation setup accepts the pod's token.

A failed exchange looks quite different: an opaque `401` `authentication_error` with the message `Authentication failed`.